A freelance web developer works on two client projects from one laptop. One project should reach only a package registry, the other needs a different set of hosts, and he is tired of editing the same rules back and forth.

Anthropic Sandbox Runtime (srt), a tool that enforces filesystem and network restrictions on processes at the OS level without a container, looks for its configuration at `~/.srt-settings.json` by default. A custom path is given with the `--settings` flag, placed before the command to run:

```bash
srt --settings /path/to/srt-settings.json <command>
```

He can keep one settings file for each project and name the right one each time he launches a command. When he leaves the flag off, srt looks for the file at `~/.srt-settings.json` in his home directory.